So that engineers can focus on real issues first, Anthropic describes handing Claude the raw output of any scanner. Claude checks each finding against the code around it to confirm it can be exploited, merges duplicates that share a root cause, and orders what remains by precondition and impact. Anthropic provides this triage in Claude Security and as an open-source Triage skill.